**Q: Any ballpark numbers on how much programmatic tool calling saves over calling MCP tools directly?**

An illustrative comparison for Model Context Protocol (MCP) hosts gives these approximate figures. With direct calling, every intermediate result passes through the model, which adds up to about 100K+ tokens. With programmatic tool calling, where the model writes code that calls the tools, a script of roughly 200 tokens goes to a sandbox. The sandbox executes the tool calls and returns a summary of roughly 15 tokens. Read these as one illustration of the difference between the two styles. Getting the programmatic path requires the client to implement the sandbox environment.